**In what order should the live loop do things after a Go reconnect to a Claude Managed Agents session? I currently switch on the event type and check for duplicates inside each case.**

Move the duplicate check to the top. For each event from the stream opened by `client.Beta.Sessions.Events.StreamEvents`, skip it if its ID is known, record the ID otherwise, and then dispatch on the type. `seenEventIDs` is the `map[string]struct{}` you filled from the listed history.

```go
tail:
for stream.Next() {
    event := stream.Current()
    if _, seen := seenEventIDs[event.ID]; seen {
        continue
    }
    seenEventIDs[event.ID] = struct{}{}
    switch event := event.AsAny().(type) {
    case anthropic.BetaManagedAgentsSessionStatusIdleEvent:
        if event.StopReason.Type != "requires_action" {
            break tail
        }
    }
}
if err := stream.Err(); err != nil {
    panic(err)
}
```

Add your other cases to the same switch, and keep the `stream.Err()` check after the loop exits.